More capacity for the deep strategic work that grows clients' businesses was the goal behind one media agency CTO's forecast about AI agents. His prediction read: "We're going to have a bunch of agents hosted in a variety of places, which will expand our team's capabilities for the deep strategic work that grows our clients' businesses." He saw the agency's existing Claude Cowork rollout, its skills library and its Managed Agents in Notion as a starting foundation, not an end point. The forecast came from Ben Vincent of Brainlabs, quoted in Anthropic's customer story on the company.